**Why are some of my "Bug report forwarded" notifications high priority and others normal?**

In the email-agent demo (anthropics/claude-agent-sdk-demos), the notification's priority is derived from the bug's priority. After forwarding, the TypeScript handler of the `forward_bugs_to_engineering` action template calls `context.notify`, which sends the user a notification, with `type: "success"`:

```typescript
context.notify(`Bug report forwarded to engineering team`, {
  type: "success",
  priority: priority.startsWith("P0") || priority.startsWith("P1") ? "high" : "normal"
});
```

A bug priority starting with "P0" or "P1" produces "high", and anything else produces "normal". With the template's four allowed values, "P0 - Critical" and "P1 - High" are high, while "P2 - Medium" and "P3 - Low" are normal. The notification text is the same each time.